Calling `String#downcase` on a header name should not draw a locale-sensitivity complaint in a review of the Anthropic SDK for Ruby. A `Data.define` or `Struct.new` also goes unreported when users can't see it because of `private_constant` or an `Internal` namespace. Actions an application can take against its own process, credentials or telemetry are likewise left out of reports. All three exclusions are written in the anthropics/anthropic-sdk-ruby REVIEW.md.